**Q: What does Claude pull out of my question before the enterprise-search plugin builds its searches?**

The search-strategy skill in Anthropic's enterprise-search plugin (GitHub repository anthropics/knowledge-work-plugins) tells Claude to extract five kinds of components from a query:

- **Keywords** are the core terms that must appear in results.
- **Entities** are people, projects, teams and tools; the memory system is used for these if it is available.
- **Intent signals** are decision words, status words and temporal markers.
- **Constraints** are time ranges, source hints and author filters.
- **Negations** are things to exclude.

Extraction is the second step of query decomposition. It comes after the query type is identified and before sub-queries are generated for each source.